"Update the oncall setup" is the request that exempts a channel or alert from Claude's attention in the claude-tag-oncall plugin for Slack. With the plugin, Claude already picks up alerts nobody asked about. A person who wants a channel or a particular alert left alone asks @Claude in the monitoring channel, the team's standing alerts channel, to "update the oncall setup" and says so. Claude restates the exception and saves it on the person's confirmation.